**A runbook with more than "apply again"**

The recovery runbook at a video-captioning company has one line for its Google Cloud bucket: rerun the setup. Noor learns that this doesn't cover every breakage and rewrites it.

The Cloud Storage bucket is customer-owned storage for Enterprise Frontier Safeguards (EFS, in beta) on Claude Platform. The repair depends on what changed:

- **Grants or settings changed:** apply again with the same values, and check that the plan destroys nothing.
- **A custom role was deleted:** run `gcloud iam roles undelete` within 7 days. An apply doesn't bring the role back.
- **A key version was disabled:** run `gcloud kms keys versions enable`. If the version is scheduled for destruction, run `restore` first.
- **Anything else:** contact the Anthropic account team.

Noor adds the deadline at the top: restore within about 46 hours of a request whose write failed, or that data can be lost.